At the front desk of a new dental office, a graduate student is handed a form asking for her insurance details, and her card is at home. That evening she also wants to work out how much she has spent on doctors and prescriptions.

The Flexpa connector for Claude, listed in the Claude marketplace, covers both kinds of question once she has authorized access to her record. Under coverage, she can ask about her plans, member IDs, group numbers and plan type, which are the sort of details the form wants. Under claims and costs, she can ask about her medical and pharmacy claims, what she paid, and a spending summary. She asks in plain language. Among the tools that Flexpa's connector provides are `get_coverage`, `get_claims` and `get_financial_summary`.